Ingrid works at a public library, and a regular visitor shows her a helpline that appeared in a banner while he was using Claude. He asks whether it can be trusted or whether it's a random number from the internet that might serve another country.

The crisis helplines shown in Claude come from Anthropic's work with ThroughLine, an organization that curates and maintains a global directory of verified crisis helplines. The resources a person sees are selected based on that person's location, so that the support options are relevant and local.

Ingrid can tell him that the directory is also available at claude.findahelpline.com. Helpline responders are not Anthropic employees, so they can't address questions about Claude, accounts, technical issues, or billing.